A wedding planner uses Claude to think through venues, caterers and guest logistics for several couples at once. She wants an add-on that holds this work as organized projects, so that Claude is not dealing with each chat in isolation, and she wonders where to look.

The Claude marketplace lists a plugin called xTiles that is aimed at this need. Its tagline is "Projects that keep Claude in context". A plugin here is an addition to Claude that comes with its own set of tools, and the xTiles listing describes turning conversations into xTiles projects and bringing those projects back into a chat.

To get it, she opens the listing at claude.com/marketplace/plugins/xtiles and clicks the "Add to Claude" link, which opens in a new tab. That link is how the xTiles plugin is installed.